**Q: I do the books for an Amazon seller. Settlements rarely line up with calendar months. Am I right that the month-end skill in Claude's Amazon Selling Partner plugin accounts for that?**

Yes. The `finance-month-end-closer` skill closes and reconciles a seller's completed Amazon month, and the plugin's marketplace listing says that it retrieves the settlements overlapping the month as well as the balances carried across month boundaries. It also retrieves the monthly activity and the payout statuses. Note the condition in that description: the skill works on a month that has been completed. The Amazon Selling Partner plugin connects an Amazon Seller Central account to Claude and is currently in beta.